An instruction injected through untrusted input cannot reach arbitrary internet destinations from Anthropic's coding environment, and the only exfiltration paths run through a small set of monitored services. That is the effect of egress-allowlisting agent traffic, as Anthropic Deputy CISO Jason Clinton described it in his July 21, 2026 article. It is one part of containing the blast radius while code is written, together with hard boundaries around identity. The controls apply on the remote virtual machines to which Anthropic moved its developers, a change Clinton called "relatively painless" and one that improved control and visibility over laptops alone.